An app's operator service account is the identity that a back end uses for two tasks in Claude Platform OAuth linked billing (beta): checking a customer's link status and calling the unlink endpoint. It authenticates with an access token obtained through Workload Identity Federation. The federation rule that issues the token has to carry the `workspace:developer` scope. That scope is the default, so a rule left at its default scope meets the requirement.